While drawing an architecture diagram for a new support tool, a solutions architect at a consultancy needed to label where trace data about Claude calls would originate. He wasn't sure whether it came from the client code, from Anthropic's side, or from both.

In Anthropic's OpenTelemetry export, which is in beta, spans come from two places. The first is the Claude SDK, which emits spans from the customer's application in Python, TypeScript, C#, Go, Java, PHP, and Ruby. The second is the API itself, whose spans are sent once an OpenTelemetry destination is added in the Claude Console. His diagram therefore got two arrows, one from the SDK and one from the API, both ending at the client's observability platform. That platform needs to accept OTLP, the protocol the export uses for traces.